The interaction test is how Anthropic's clinical-trial-protocol skill (anthropics/healthcare) checks for subgroup differences in Section 9.4.7. It fits a regression model with a subgroup × treatment term:

```
Outcome = Treatment + Subgroup + Treatment×Subgroup + [Covariates]
```

The p-value for the interaction term indicates whether the treatment effect differs between subgroups. P < 0.10 is considered suggestive of interaction, a more lenient level than 0.05 because of low power. When the interaction p-value is below 0.10, the protocol calls for describing the difference and noting its exploratory nature.